**Q: My plugin writes a notes file into its own folder. After IT updated a completely different plugin in our Claude Desktop on 3P marketplace, the notes vanished. Bug?**

That's expected behavior. A marketplace update can replace the folders of all that marketplace's plugins on the device, including plugins other than the one that changed. When that happens, files a plugin saved in its own folder are lost, and so are any edits a user made to the files there.

Change the plugin so it saves its data somewhere else, such as the user's home folder.